In Claude Managed Agents, `initial_events` is an optional array on the session create request that lists events to send at creation. When it is left out, the platform registers the session with status `idle` and starts no work. The sandbox, the isolated container where the agent's tools execute, is not provisioned at that point; it is set up when the session first needs it. An empty array, `initial_events=[]`, has the same effect as omitting the field.